Exact phrases that users would say are what a Claude Code skill's description should quote, so that those phrases trigger the skill. The description is phrased in third person and kept concrete, on this pattern:

```yaml
description: This skill should be used when the user asks to "specific phrase 1", "specific phrase 2", "specific phrase 3".
```

The line belongs in the YAML frontmatter of SKILL.md, between `name` and `version: 0.1.0`, in the template supplied by the skill-development skill of the plugin-dev plugin.